**Design note: what `--restricted` changes about permissions in Claude Code**

*Context.* Our launch script is gaining an option to start Claude Code with `--restricted`, which requires Claude Code v2.1.248 or later. This note records how the flag interacts with permission modes and with protected paths, the small set of paths that hold repository state and Claude's own configuration.

*Bypass is unavailable.* The script must not combine these flags:

```bash
claude --restricted --dangerously-skip-permissions
```

Claude Code refuses `bypassPermissions` in a restricted session and reports `Error: bypassPermissions not supported in restricted mode`. The remedy is to drop the flag or setting that enables bypass, or else to launch without `--restricted` or `CLAUDE_CODE_RESTRICTED`.

*The classifier loses one power.* In `auto` mode a classifier model normally decides on protected-path writes. In a session started with `--restricted`, the classifier can't approve them.

*Memory files lose their exemption.* `.claude` is a protected directory with exceptions. Two of them apply only without `--restricted`: Markdown files in the project's auto memory directory (for example `~/.claude/projects/<project>/memory/`) and Markdown files in a subagent memory directory (for example `.claude/agent-memory/`). The other listed exceptions carry no such condition. They are Claude's own git worktrees under `.claude/worktrees/`, the current session's own plan files in `~/.claude/plans/` or the configured `plansDirectory`, and a background session's own scratch directory at `~/.claude/jobs/<id>/tmp/`.

*A separate control for settings files.* While the setting `permissions.blockWritesOutsideWorkingDirectories` is on, Claude Code refuses writes to settings files by the `Write`, `Edit`, and `NotebookEdit` tools. That refusal holds in every permission mode.